**Q: What `pollIntervalMs` range is honored for a brand-new MCP task in Claude Code cloud sessions and claude.ai chats? I was thinking of 500 for quick jobs and 60000 for slow ones.**

Neither value is a good fit. `pollIntervalMs` is the number of milliseconds your MCP (Model Context Protocol) server requests between status checks on a task. In Claude Code cloud sessions and claude.ai chats, expect checks on a new task to follow a value from 1000 to 30000.

A lower value such as 500 can be raised to 1000. A value above 30000, such as 60000, can be followed as sent, which delays the result, so stay at 30000 or below. If you omit the field, expect at most 10 seconds between checks.